**Q: Since `bash` and `text_editor` come from Anthropic, I assume Anthropic runs the commands and edits on its servers?**

Anthropic publishes the schemas for those tools, but your application does the executing. On the Claude API they are called Anthropic-schema tools, and there are five:

- `memory` manages scratchpad memory.
- `bash` runs shell commands.
- `text_editor` edits files.
- `computer` controls a desktop.
- `browser` controls a browser.

Execution works exactly as it does for a tool you define yourself. The response contains a `tool_use` block, your code performs the operation, and you reply with a `tool_result` block. When Claude calls `bash`, for instance, your application is the one that runs the shell command and reports the output.